**How the example `spawn.sh` handles credentials**

`spawn.sh`, the example spawn script for self-hosted Claude Managed Agents (beta), sends one credential into the sandbox: the work item's secret, which the worker uses to authenticate. The environment key remains on the host because `docker run` names only five variables:

```bash
exec docker run --rm \
  -e ANTHROPIC_SESSION_ID -e ANTHROPIC_WORK_ID \
  -e ANTHROPIC_ENVIRONMENT_ID -e ANTHROPIC_BASE_URL \
  -e ANTHROPIC_WORK_SECRET \
  -v "/host/outputs/$ANTHROPIC_SESSION_ID":/workspace \
  your-image
```

When another command takes the place of `docker run`, give it these five and nothing more. The script's full environment contains `ANTHROPIC_ENVIRONMENT_KEY`.